**Our Verified connector listing is still unpublished. Can new users already sign up through it with their Claude account?**

No. Verified status is necessary but doesn't cover everything. To let people sign up with Claude while adding your connector (a beta feature), the listing has to meet three conditions:

1. It's a Verified listing for that connector. A Community listing doesn't qualify.
2. It's published.
3. It has one server address.

Yours passes the first and fails the second until you publish it. Confirm the third before you go further. The listing is only part of the prerequisites: the connector must also be remote, with **Authentication requirement** set to **Always required** and no form in Claude before it connects.